**Q: My parser crashes on some Claude Code `api_retries_exhausted` events because `status_code` is missing. Isn't it always set? What fields can I expect?**

It isn't always set. On the `claude_code.api_retries_exhausted` OpenTelemetry event, which Claude Code logs when an API request fails after more than one attempt, `status_code` holds the HTTP status as a number and is left out when the error wasn't an HTTP error. Make it optional in your parser.

The event's other request-specific attributes are:

* `model`: the model that was used
* `error`: the last error message
* `total_attempts`: how many attempts were made in total
* `total_retry_duration_ms`: wall-clock time spanning all of the attempts
* `speed`: `"fast"` or `"normal"`

When `status_code` is absent, `error` is the field that describes the final failure.